Staying current with Medicare coverage rules is a recurring task for healthcare administrators and compliance officers. They may want to know whether a new National Coverage Determination (NCD) was published, whether a Local Coverage Determination (LCD) was recently updated, or whether a proposed LCD needs review. Asking Claude "What Medicare coverage policies have changed in the last 30 days?" addresses this when the CMS Coverage connector is in place. The changes it tracks concern Medicare Part B only.